# Annotated terminal session: one capture, two request pairs

An engineer has recorded three request bodies from a chat application on Claude Fable 5.1, a Claude API model with preserved thinking. On such a model, each `thinking` block carries a `signature` recording the system prompt, tools and messages that came before it, so editing that earlier content costs the reasoning. The bodies sit in one `.jsonl` file, one request per line, in send order.

```text
python3 shared/preserved-thinking-migration/prefix_diff.py captures/conversation-0001.jsonl
```

The Python script `prefix_diff.py` takes that single conversation and compares request 1 with request 2, then request 2 with request 3. It overlooks the differences that the API overlooks.

**First pair.** The verdict is `MATCH`, but the count on the line `replayed thinking blocks in the later request` is 0. The engineer draws no conclusion, because there was no block to check. A zero is common for a conversation's opening pair and for harnesses that strip thinking.

**Second pair.** The count is above 0, so this result is evidence. It is a `MISMATCH`:

```text
kind=system_changed; pattern=system_rerendered; sections=system; changed_validated=system.0
system[0] changed at char 53: "... Be concise." -> "... Be concise. Current time: 2026-09-02T15:04:05Z."
```

The first line is the verdict, written in the API's vocabulary. The second is the attribution line, which names the site and the first changed character: a current-time stamp was added to `system[0]`. Other edits are addressed by path in the same way. A stripped reminder block appears as `messages[2] (user) content[1] (text) removed`, and dropped turns as `messages[1..2] removed (assistant, user)`.

**What goes in the notes.** The engineer records `system_rerendered` as provisional. The script's `pattern` is a guess, and the API's own header is the authority if the two disagree.